**`size` on an MCP `Resource`**

`size` is an optional number on the `Resource` type, which describes a known resource that a server can read in the Model Context Protocol (MCP) 2026-07-28 schema. It reports the size of the raw resource content in bytes, if that size is known. The measurement is taken before base64 encoding and before any tokenization. Hosts can use the value for two purposes: displaying file sizes and estimating context window usage.

```ts
size?: number;
```